**Q: We push the third-party Claude Desktop config through MDM, so users are locked to our provider. Correct?**

Only partly. End users can't edit a Claude Desktop on third-party (3P) configuration that MDM delivers, but they have two ways to leave it:

1. They can switch to standard Claude Desktop by signing in to claude.ai.
2. On Claude Desktop 2.37337.0 or later, a user who signs in to any organization that uses the admin console can move the device to that organization's configuration.

To prevent both changes, restrict the device to Claude Desktop on 3P in the MDM profile. Delivering the provider configuration through MDM without that restriction leaves both routes open.